Devraj, a back-end engineer at a logistics company, is about to paste the code that reads past calls from Zoom's example app into his own service. He wonders whether it reads the response the way newer integrations should.

The Zoom plugin, a partner-built Claude plugin, reviewed Zoom's CRM-Sample in its phone skill and flagged this spot. The review found that the sample still mapped responses via this path:

```
data.call_logs
```

The plugin calls that a legacy shape and notes that migration docs push toward the call history/call element shapes instead. Code copied from the sample would carry the older mapping with it. The plugin's guidance is to apply migration-safe normalizers for call history fields and to validate each endpoint payload against the current Zoom Phone API docs, so Devraj should do both before relying on `data.call_logs`.